**Does Claude Cowork stop at a chart image, leaving me to assemble the slide in PowerPoint myself?**

It can build the slide for you. Claude Cowork creates a formatted, board-ready PowerPoint slide with the chart and key takeaways, and saves it to a folder that you name. After Claude has produced a comparison chart, such as revenue growth against GDP and inflation, follow up with a request like this:

```text
Create a single PowerPoint slide with the chart, the key numbers, and
three bullet points I can use as talking points. Save it to my
board-prep folder.
```

The slide lands in that folder on your computer, so you don't download anything from the chat. Spot-check the figures against an original board deck before the meeting.